**Searching company-wide information from one place**

Some questions call for searching several of an organization's tools together: SharePoint team documents, Slack channels open to the whole company, files that colleagues have shared, or a company knowledge base. Claude offers one place for that kind of search, though an admin has to set it up and connect it to those company-wide sources first. Users should look in their Claude sidebar for the project named "Ask [Your Company Name]" and ask their question there.